When someone schedules a Zoom meeting, an integration listening on Zoom WebSockets can learn about it from one event. The example in the Zoom plugin's event reference puts the meeting's `id`, `uuid`, `host_id` and `topic` in `payload.object`, along with its `type`, `start_time`, `duration` and `timezone`. The event fired on scheduling is named `meeting.created`, and its sample object reads:

```json
"object": {
  "id": 1234567890,
  "uuid": "abcdefgh-1234-5678-abcd-1234567890ab",
  "host_id": "xyz789",
  "topic": "Weekly Team Sync",
  "type": 2,
  "start_time": "2024-01-25T10:00:00Z",
  "duration": 60,
  "timezone": "America/Los_Angeles"
}
```